Librarians using a cataloguing chat mostly work straight through, but a patron sometimes interrupts them for several minutes. The developer wants a threshold: how many interruptions before paying for longer prompt storage makes sense?

Anthropic measured one for Claude Fable 5.1. On its 20-issue triage job, the 5-minute and 1-hour prompt cache durations broke even at 3.1% of turns paused. The surrounding results fit: with no pauses the 5-minute cache was cheaper ($2.42 USD per session against $3.09 USD), and with 10% paused the 1-hour cache was ($2.96 USD against $4.50 USD).

The developer should count the gaps between requests. If 12 of 600 turns follow a gap that outlasts five minutes, that is 2%, which favors the 5-minute cache. At 30 of 600, or 5%, the 1-hour cache is favored. The 3.1% figure comes from that model and job, and it does not cover keep-alive requests.